**`getDisplayMedia` as the screen capture test for Zoom web apps**

`navigator.mediaDevices.getDisplayMedia` is what the browser-support reference in the Zoom plugin for Claude (`anthropics/knowledge-work-plugins`) looks for to detect screen capture support with the Zoom Meeting SDK for Web. The expression has two parts: it first confirms that `navigator.mediaDevices` exists, then that `getDisplayMedia` on it is a function. The result goes into `hasScreenShare`.

```javascript
// Check screen capture support
const hasScreenShare = navigator.mediaDevices && 
                       typeof navigator.mediaDevices.getDisplayMedia === 'function';
```